Claude Tag turns an `@Claude` mention into a Claude Code cloud session. When someone writes `@Claude` in a channel or thread of a team conversation, Claude Tag spawns a cloud session, which is a task run in a fresh cloud sandbox cloned from GitHub. It suits teams that want to start tasks directly from the conversation they are already having.